Javier already represents a software company at conferences as one of its community faces. He would like to lead Claude events in his city too, but he can't tell whether holding both roles would be a conflict.

Anthropic has one request on this point for the Claude Community Ambassadors program, its program for local Claude community leaders: it asks that an Ambassador not also be an ambassador for a company whose core business competes with Anthropic's. The test is the other company's core business. Javier may find that hard to judge, and Anthropic gives a procedure for that case. Applicants who are unsure should mention it in their application, and Anthropic will follow up. He can name his existing role when he applies and let Anthropic respond.